**Q: We've been running plain `ant beta:worker poll` and plan to add `--on-work` so each session gets its own container. Does that change what we're responsible for?**

Yes, forwarding the work item's secret becomes your job. This is the credential Anthropic issues for a single session in self-hosted Claude Managed Agents (beta).

Without `--on-work`, `ant beta:worker poll` claims and runs sessions in one process and passes the secret along itself. The SDK's `EnvironmentWorker` does the same with `run()` (`Run()` in Go). Once you add `--on-work`, or switch to an SDK poller, your code stands between the claim and the worker, so nothing carries the secret across unless you do. Hand it only to the sandbox that serves that session, because the agent's commands can read the worker's environment variables.